An organization on Claude Platform may send requests to several Claude models from a single workspace and ask which of them get Zero Data Retention (ZDR). If that workspace has Enterprise Frontier Safeguards in effect, the answer is all of them: each request, to each model in the workspace. Enterprise Frontier Safeguards (EFS) is the beta form of ZDR for eligible organizations using Claude's most capable models, and on Claude Platform it operates per workspace rather than per model.